**Our agents call a lot of tools in production and I can't tell where quality drops or cost climbs. Does Claude Marketplace have anything for following what an agent does?**

Datadog Agent Observability is built for that job. It traces agent execution through tools and services. Anthropic says it helps teams improve agent quality, performance and cost efficiency by surfacing production patterns and recommending fixes. The product appears on Claude Marketplace, Anthropic's catalog of partner tools and services, as development infrastructure for engineering teams, and it was part of the set of additions announced on November 4, 2026.